**Deprecation notices removed for retired spellings (Claude Desktop v2.37337.1, 3P)**

Deprecation notices for several older configuration spellings were removed, as a breaking change for third-party (3P) deployments, in Claude Desktop v2.37337.1 (2026-10-13). The spellings had stopped being accepted on October 7, 2026:

- header maps written as a string or list
- `inferenceGatewayAuthScheme: "auto"`
- the `ask-session` permission value
- older `managedMcpServers` entry forms
- the `orgPluginSettings` record form

From that release, each was reported like any other invalid value.